# How to build a Claude learning path for a small business or nonprofit

These steps use Claude Academy, which hosts use cases, tutorials and courses.

1. **Open the full catalog.** Go to academy.claude.com/all, the "All resources" page. It lists all 331 resources in one place.

2. **Pick the AI Fluency course for your kind of organization.** Both options use the 4D Framework, which stands for Delegation, Description, Discernment and Diligence, and both stress staying true to your mission and values.
   - A nonprofit takes "AI Fluency for nonprofits". Its 9 lessons and 1 quiz run 4 hours and cover research, writing, data analysis and organization-wide AI adoption.
   - Owners and staff of a small business take "AI Fluency for small businesses". Its 8 lessons and 1 quiz run 3.5 hours and apply the framework to everyday tasks such as research, customer data and operations.

3. **Learn Claude for daily work.** "Claude 101" starts at your first conversation and effective prompting, then moves to projects, artifacts, skills and connected tools. Set aside 2.5 hours for 13 lessons and 1 quiz.

4. **Learn to delegate larger jobs.** For work with many steps, "Introduction to Claude Cowork" teaches delegating it to Claude in Cowork. You set up workspaces, give context, run task loops, and use plugins for research, documents and browser tasks. It has 14 lessons and 1 quiz and also takes 2.5 hours.

5. **Total the time.** The nonprofit path is 4 + 2.5 + 2.5 = 9 hours per person. The small business path is 3.5 + 2.5 + 2.5 = 8.5 hours.